Resources are the application-controlled server primitive in version 2026-07-28 of the Model Context Protocol (MCP) specification. They consist of contextual data that the client attaches and manages. In the MCP control hierarchy, which sorts the server's building blocks by who controls them, Resources sit with the application, while Prompts sit with the user and Tools sit with the model.